Mintlify's customers had two persistent problems before the documentation platform adopted Claude, as Anthropic's case study tells it. Their developer relations teams were overwhelmed by repetitive questions that the documentation already covered, and their documentation couldn't keep pace with rapidly evolving codebases. API endpoints would change, code examples would become outdated and parameter names would drift, often without anyone noticing for weeks or months. Technical writers who reviewed commits manually couldn't keep up with the volume of changes.